**Q: We run both free and paid feeds with the `reg-feed-watcher` skill from anthropics/claude-for-legal. My understanding is that a document showing up in both gets merged, and that each scheduled run starts where the last one ended. Do I have that right?**

Yes on both counts, as far as the skill's instructions go. Because the same document may appear in multiple sources, the skill tells Claude to de-duplicate across its feed tiers, which include free feeds such as the Federal Register API and paid ones such as the CourtListener MCP. Where there are duplicates, Claude is told to prefer the richest source for the enriched output. The skill also says to record the check timestamp after pulling, so that the next scheduled run pulls from that point forward.